**Is there a prompt fix for cryptic output after many tool calls?**

*Claude Fable 5 ends big agentic jobs with arrow chains and implementation minutiae. I figured that's just how it writes and I'd post-edit.*

A communication-style addendum, a short block about how to write for the user, mitigates it. In extended or agentic conversations, Claude Fable 5 can produce dense arrow-chain shorthand, deep implementation detail, overly technical phrasing, or references to thinking you never saw.

The addendum works by distinguishing two audiences, and it opens this way:

```text
Terse shorthand is fine between tool calls. Your final summary is different: it's for a reader who didn't see any of that.
```

Compact notes remain allowed while the work is under way. The stricter standard applies to the closing message, which goes to someone who missed all the intermediate steps.